Grading a competitor-pricing report in Claude Managed Agents works from criteria that can be checked. One might require a single `report.md` in `/mnt/session/outputs/`. Others might demand a URL cited for each claim, a summary table giving each competitor a row, prices current on the run date with their origin stated, and no leftover placeholders, TODOs or empty parts. Written as a Markdown list in a Python string, these become the `content` of a `text` rubric on the `user.define_outcome` event.

```python
rubric = {"type": "text", "content": STARTER_RUBRIC}  # STARTER_RUBRIC: the Markdown list as a string
```